**Q: I came across a "clean up a stale deal" example in Anthropic's Small Business plugin. Is that a real customer story?**

No, it is a made-up worked scenario. It belongs to the crm-autopilot skill, part of Anthropic's Small Business plugin in the GitHub repository anthropics/knowledge-work-plugins, and lives at `small-business/skills/crm-autopilot/reference/examples/cleanup-deal.md`. The scenario illustrates the skill's cleanup path: a user asks the skill to audit one specific HubSpot deal, here called "Acme Q2 Expansion," and the skill surfaces its findings and waits for approval before writing anything. The deal, its contacts Sarah Lin and Ben Rivera, and their emails are setup details for showing how the skill is meant to behave.